**Q: Claude said it wanted to use my weather tool, and then nothing happened. Why didn't it run?**

Running it is your job. With custom tools on Claude Platform, Claude only asks to call a tool; it does not execute it. The flow has three parts:

1. You define the tool with a name, a description and an input schema.
2. Claude asks to call the tool.
3. Your code runs the tool and returns the result to Claude.

You have reached step 2. Your application now needs to take Claude's request, fetch the weather using the input Claude supplied, and send the result back so that Claude can continue from it.